**Adding `input_examples` to a tool with an optional parameter**

`input_examples` supplies sample inputs within a Claude API tool definition. Its value is an array of objects, and every object has to be valid against the tool's `input_schema`. The field is worth considering for tools with optional parameters, nested objects or format-sensitive inputs. For a `get_weather` tool with a required string `location` and an optional `unit` limited to `celsius` or `fahrenheit`, both of these samples are valid:

```json
{
  "input_examples": [
    { "location": "San Francisco, CA", "unit": "fahrenheit" },
    { "location": "San Francisco, CA" }
  ]
}
```